A support engineer, Ravi, receives a ticket containing four long identifiers pasted without labels and the request "please retire this job." He has to work out which string refers to what before he touches anything.

The prefixes help. In the Claude API's example deployment object for Managed Agents (beta), where a deployment is a configured instance of an agent, the deployment ID starts with `depl_`, the agent ID with `agent_`, the environment ID with `env_`, and vault IDs with `vlt_`. Archive Deployment, `POST /v1/deployments/{deployment_id}/archive`, takes the deployment's ID, so Ravi wants the `depl_` string.

The agent is not stored as a bare ID. The deployment's `agent` field is an object that also carries a type and a version number:

```json
"agent": {
  "id": "agent_011CZkYpogX7uDKUyvBTophP",
  "type": "agent",
  "version": 1
}
```

The environment appears in `environment_id`, and the vault IDs in the `vault_ids` array.